`.Raw()`, a method on the per-property metadata under a response struct's `JSON` field in the Anthropic Go SDK, returns the property's raw JSON as a string. A number 1 comes back as `"1"`, a `null` as `"null"` (equal to `respjson.Null`), and an omitted property as `""` (equal to `respjson.Omitted`). For `{"owners": 1, "name": null}` decoded into an example struct `res` that also defines `Age`:

```go
res.JSON.Owners.Raw()                  // "1"
res.JSON.Name.Raw() == respjson.Null   // true
res.JSON.Age.Raw() == respjson.Omitted // true
```